`output_config: { format: zodOutputFormat(ContactInfoSchema) }` is how a Zod schema enters a JSON outputs request, one that fixes the format of Claude's response, in the Claude TypeScript SDK. `zodOutputFormat()`, imported from `@anthropic-ai/sdk/helpers/zod`, transforms the schema. `client.messages.parse()` then validates the reply and places it in `parsed_output` with a type matching the schema.

```typescript
import { z } from "zod";
import { zodOutputFormat } from "@anthropic-ai/sdk/helpers/zod";

const ContactInfoSchema = z.object({ name: z.string(), email: z.string() });
const client = new Anthropic();

const response = await client.messages.parse({
  model: "claude-opus-5-6",
  max_tokens: 1024,
  messages: [{ role: "user", content: "Extract: John Smith, john@example.com" }],
  output_config: { format: zodOutputFormat(ContactInfoSchema) }
});
console.log(response.parsed_output);
```